Elena sells running shoes and is sure that the end of an ad campaign explains her weak fortnight. She asks her back-office assistant to confirm it. Under the `performance-insights` skill in Anthropic's anthropics/commerce-agents repository, the merchant agent is to check candidate causes against tool data for the same dates. The candidates it lists are campaign windows, stockouts or sell-outs, and price moves that are applied or pending. Something is called the cause only when two conditions hold: its timing lines up, and the movement sits in the segment it would affect. Otherwise the agent reports a correlation and names the read, the data lookup, that would settle it. If Elena's campaign promoted trail shoes but the decline sits in road shoes, the second condition fails, and the campaign is not to be named as the cause.